A systems engineer at a university exports fresh Claude Desktop settings and finds names that differ from his old file. Some of his lab's Linux machines haven't been updated in weeks.

Claude Desktop v19.56994.1 (2026-12-22) began showing newer names for four managed settings in the settings reference, the policy templates, and the Setup window's macOS and Windows exports:

- `allowedEgressHosts` for `coworkEgressAllowedHosts`
- `taskSessionRetentionDays` for `coworkSessionRetentionDays`
- `workspaceVmDiskSizeGB` for `coworkVmDiskSizeGB`
- `workspaceVmIpv6Enabled` for `coworkVmIpv6Enabled`

Both names work from 19.28495.0 on. Versions before that read only the old names, and on Linux they can refuse a whole settings file that holds a new one. He therefore keeps the old names, which every machine in the lab reads, until all of them run 19.28495.0 or later.